**"Move focus to the editor with Escape" and Claude Code**

"Move focus to the editor with Escape" is a JetBrains option under **Settings → Tools → Terminal**. Unchecking it is one fix when the ESC key doesn't interrupt Claude Code operations in a JetBrains terminal. The alternative, on the same settings page, is to click "Configure terminal keybindings" and delete the "Switch focus to Editor" shortcut. Either change is enough. Apply it, and ESC can interrupt Claude Code properly.